**Rules for `multiagent.coordinator.agents` entries**

`multiagent.coordinator.agents` lists the agents that a coordinator may spawn in the Anthropic Terraform provider's `anthropic_beta_bedrock_agent` resource (a Managed Agents agent on Amazon Bedrock). Its entries must reference distinct agents after `self` and string forms are resolved, and at most one entry can be `self`. No two entries can name agents with the same name, in any letter case. Every referenced agent must exist, must not be archived, and must not itself have `multiagent` set (depth limit 1).